**Worked example: counting a duplicate work order**

The data-consolidate skill in the Claude for Manufacturing plugin assigns Class 8, duplicate key, when a key appears more than once on a side of a join where it should be unique. Typical cases are one production work order listed twice with different quantities, or one lot number found on two different parts.

The skill's reference gives an illustrative case, work order WO-88201, with three rows:

| Row | Shift | Quantity |
|---|---|---|
| 1 | 07:00 | 509 good |
| 2 | 07:00 | 480 good |
| 3 | 23:00 | 95 |

**Step 1: find the grain.** "Unique" means unique at the tab's grain, the combination of fields that identifies one row, as set by the contract. On the `production_output` tab, the grain is production work order, shift and production day. One work order on two shifts is therefore two legitimate rows.

**Step 2: count the collisions.** The count is the rows that collide at the grain, taken from the query. Here the 509 and 480 rows, both on the 07:00 shift, are the duplicate. The 95 on the 23:00 shift is its own shift.

**Step 3: state both numbers.** Claude is told to say how many rows the key has and how many of them collide. For WO-88201, that is three rows with two colliding.

**Step 4: hand the decision to the user.** Class 8 has no automatic fix, ever, and the skill forbids silently picking one row. Claude is to show both colliding rows with their full values and let the user say which is real. Adding 509 and 480 together would be wrong, and so would keeping 509 because it is larger; the reference notes that both errors are invisible once done.